An organization that wants to stop its Claude Code users from using a particular plugin marketplace, such as the GitHub repository `untrusted/plugins`, can place that source on a blocklist in managed settings. The key is `blockedMarketplaces`, and until it is set no marketplace is blocked.

```json
{
  "blockedMarketplaces": [
    { "source": "github", "repo": "untrusted/plugins" }
  ]
}
```

Entries are marketplace source objects, shaped like those of the `strictKnownMarketplaces` allowlist. The check runs at five moments: marketplace add, plugin install, update, refresh and auto-update.